**Q: Writing migration tests for Claude Opus 4.8 to Claude Opus 5. Which combinations of thinking and effort should I expect to be rejected?**

Test for two failures. When Claude Opus 5 launched on July 24, 2026, it returned a 400 error for requests that combined this setting with effort `xhigh` or `max`:

```
thinking: {"type": "disabled"}
```

The same setting is accepted on Claude Opus 5 at effort `low`, `medium` or `high`. Anthropic flagged this as a breaking change from Claude Opus 4.8, so check every code path that turns thinking off and also raises effort. Claude Opus 5 has thinking on by default, so a request at `xhigh` or `max` can be fixed by removing the disabled setting. The other fix is to lower effort to `high` or below.